# Interview prompts: does the candidate understand plugin identity?

A team hiring for tooling on the Plugins API can use these prompts. The API serves Claude Enterprise organizations only, not Claude Console organizations or those with HIPAA readiness enabled.

**"Two rows are both named `deploy-helper`. Is that a bug?"**
A strong answer says no. A `name` is unique only inside its marketplace, so the candidate should compare `marketplace_id` (prefixed `marketplace_`), which points to an organization marketplace or a member's personal one, and should key on `id` (prefixed `plugin_`). Extra credit goes to noting that a member can rename their own plugin in claude.ai, while an organization-owned name is fixed.

**"A lookup failed. What do `400` and `404` tell you?"**
The first means that the `plugin_id` lacks the `plugin_` prefix. The second means that the prefix is present but the plugin is not in the organization's inventory.

**"`organization_installation_preference` is `null`. Why?"**
The candidate should look at `owner`. A value of `{"type": "user", "user_id": "user_..."}` marks a member-owned plugin, which reads `null` for that field and for `organization_installation_preference_inherited`. A plugin with `{"type": "organization"}` reports the organization-wide setting and whether it comes from the marketplace's default.

**"A new build was uploaded, but `reach` did not change. Explain."**
One explanation is that the build is not served. The object has two `pluginver_` IDs: `served_version_id` for what members get and `latest_version_id` for the newest version. The `reach` value (`contained`, `privileged`, `remote`, or `null`) describes the served version, as do `display_name`, `description`, `manifest_version`, `content_scan`, and `components`. That design lets one list call show what members are being served.